**Q: Batching looks so much cheaper. Is there any reason not to move our whole agent onto it?**

There are three. The Claude Batch API fits when no one is waiting on the response and a loop's inputs can be fetched up front. A synchronous chat cannot absorb its 24-hour window. A task whose next fetch depends on the previous result cannot be flattened into one shot. Flattening can also change how the model reasons: in the Claude Cookbook cost-optimization guide (August 2026), a batched Sonnet claims agent at medium effort ran at roughly half the interactive cost but scored 9/10 in both trials instead of 10/10. It missed a claim whose fraud record looked clean but carried a note that the score needed recomputing. Treat batching as an architecture decision and check it against your eval.